# Design note: handling two kinds of Claude Code traffic at an LLM gateway

**Context.** Our organization operates a third-party LLM gateway that receives Claude Code requests and forwards them to a model provider. The alternative is Anthropic's own Claude apps gateway, which is self-hosted and comes with SSO sign-in and OTLP telemetry. This note covers the product we already run, which Anthropic does not endorse, maintain or audit.

**Traffic type A: gateway credential.** These requests come from developers with an active gateway credential variable or `apiKeyHelper`. They are charged per token, and the charge goes to the owner of the credential that the gateway forwards upstream. The paying account therefore follows our routing:

- For traffic sent to Anthropic, it can be the organization's Anthropic Console account.
- For traffic routed to a cloud provider, it is our Amazon Bedrock, Google Cloud's Agent Platform or Microsoft Foundry account.

**Traffic type B: claude.ai subscription login.** These requests come from developers who set `ANTHROPIC_BASE_URL` but have no gateway credential or company sign-in, so their saved claude.ai login authenticates them. If the gateway relays this traffic to Anthropic, it has to pass along `Authorization` and the OAuth capability carried in `anthropic-beta`.

**Decisions.**

1. Record who owns each upstream credential, because that owner pays for type A traffic.
2. Review any rule that strips or rewrites headers, so that type B traffic bound for Anthropic keeps both required items.
3. Keep the gateway product updated, since Claude Code adds capabilities with each release and a gateway that does not forward them breaks the matching features.